**I'm new to Zoom Contact Center and want historical numbers on how our queues and agents performed. Which API paths should I look at?**

Look at the historical dataset endpoints of the Reports V2 (CX Analytics) tag. The Contact Center reference in the partner-built Zoom plugin (`anthropics/knowledge-work-plugins`) lists eight of them, all GET requests under `/contact_center/analytics/dataset/historical/`. The final path segment names the dataset: `agent_performance`, `agent_timecard`, `disposition`, `engagement`, `expert_assist`, `flow_performance`, `outbound_dialer_performance` or `queue_performance`.

For queues and agents, with the base URL `https://api.zoom.us/v2`, the requests are:

```
GET /contact_center/analytics/dataset/historical/queue_performance
GET /contact_center/analytics/dataset/historical/agent_performance
```

Scopes are defined per operation, so check the Zoom API Hub operation page for the exact scopes before implementing.